`/ai-governance-legal:cold-start-interview` is the setup command of the `ai-governance-legal` plugin in Anthropic's claude-for-legal repository.

```
/ai-governance-legal:cold-start-interview
```

Before running it, users are advised to have several materials ready, if they exist: their AI policy or acceptable use policy, one prior impact assessment, their key vendor AI agreements, and a model inventory or approved tool list.